**Glossary for administrators of Agent Skills**

**Agent Skill.** A directory made up of a `SKILL.md` file and any bundled files that supports a particular workflow for Claude. A custom Skill is one that an organization writes and uploads itself.

**Surface.** A place where Skills are used, such as the Claude API, claude.ai or Claude Code. Custom Skills do not sync across surfaces. Uploading one to the API does not make it appear on claude.ai or in Claude Code, and a Skill added on either of those does not appear on the API. Uploads and management are separate for each surface.

**Synchronization process.** The mechanism that keeps copies of a Skill consistent from one surface to another. An organization deploying to several surfaces has to implement this process itself.

**Workspace scope.** The reach of a Skill distributed through the Skills API: all members of the workspace have access to it. Sharing follows different rules on Claude Models on Google Cloud (Anthropic managed), so this definition should not be assumed there.

**Internal registry.** A catalog that the enterprise maintains, with a record for each Skill. Three of its fields are defined next.

**Purpose.** The registry field naming the workflow that a Skill supports.

**Owner.** The registry field naming the team or person responsible for maintaining the Skill.

**Version (registry field).** The version of the Skill that is currently deployed.

**Provenance.** Assurance about where a Skill's contents came from. The recommended way to ensure it is to use signed commits in the repository that stores the Skills.